**Using AWS credentials to fetch an eligibility list file**

AWS credentials authenticate this request: the access key ID and secret go to `--user`, the session token goes in `x-amz-security-token`, and `--aws-sigv4` signs the call for `aws-external-anthropic` in the chosen region.

```bash
curl https://aws-external-anthropic.$AWS_REGION.api.aws/v1/user_profiles/eligibility_lists/$ELIGIBILITY_LIST_ID/content \
    -H 'anthropic-version: 2026-10-21' \
    -H 'anthropic-beta: platform-efs-attestation-2026-11-05' \
    --aws-sigv4 "aws:amz:$AWS_REGION:aws-external-anthropic" \
    --user "$AWS_ACCESS_KEY_ID:$AWS_SECRET_ACCESS_KEY" \
    -H "x-amz-security-token: $AWS_SESSION_TOKEN" \
    -H "anthropic-workspace-id: $ANTHROPIC_AWS_WORKSPACE_ID"
```

`$ELIGIBILITY_LIST_ID` holds the ID of the eligibility list version whose file is wanted. This is how an approved platform calls the beta Download Eligibility List endpoint on Claude Platform on AWS.